**Putting an end to the retry loop**

A property-management company's script checks whether its tenant-letters plugin upload was stored, finds nothing, uploads again and fails again. It repeats this instantly and without end.

Two controls belong in any such loop against the Claude Platform Plugins API. The first is backoff: wait between uploads instead of firing them back to back. The second is a stopping point, which you choose yourself. Repeated uploads can store duplicate versions, and an individual version can't be deleted.

On reaching the limit, stop uploading and contact support with the `request_id`, so log it from failed responses. Remember when counting that one SDK call can send the upload up to three times by default. In Python, setting `max_retries` to `0` on the uploading client sends one request per call.